**What does the ruby-lsp plugin for Claude Code actually do?**

The ruby-lsp plugin is a Ruby language server for Claude Code. Its README describes its purpose as "providing code intelligence and analysis." The plugin sits in the `plugins/ruby-lsp` folder of Anthropic's claude-plugins-official repository on GitHub. That repository's top-level README describes `/plugins` as the directory for internal plugins developed and maintained by Anthropic, and the repository also hosts the `claude-plugins-official` marketplace for Claude Code. If you write Ruby and use Claude Code, ruby-lsp is the plugin in that repository that supplies language server support for your code.